**We picked "Block unmanaged apps" thinking people would fall back to a managed version, but now nobody has any Claude app on their phone. What did we miss?**

Most likely Claude for Intune was never set up. In the Mobile app restriction setting, Block unmanaged apps blocks Claude for iOS and Claude for Android and leaves Claude for Intune as the one mobile app that still works with a work account. That app has to be set up first, and without it this option leaves users with no mobile app.

Check two other conditions as well. Claude for Intune is available on Enterprise plans, and it's available for iOS. Set it up before you select Block unmanaged apps if you want people to keep a mobile option.